A product designer working on a desktop assistant pictures a bad moment: a form from a connected server pops up while the user is doing nothing, asking for a shipping address with no hint of why. She wants grounds to rule this out.

The Model Context Protocol (MCP) proposal SEP-2260 (created 2026-02-16, Final) supplies them. It requires elicitation (a server asking for user input), sampling (a server asking for LLM assistance) and `roots/list` requests to be associated with an originating client request. One stated reason is user experience: people understand that sampling or elicitation happens because they initiated an action, not spontaneously. Another is a smaller security surface: the client has context for the scope in which the requested information will be used, so it can better decide whether to provide it. The current MCP specification remains the authoritative text.